# Design note: the order of latency work for a Claude API agent

**Principle.** Changes that leave the model alone come first. How much the model reasons, and which model reasons, together set the intelligence ceiling: the hardest problem the application can still solve. A smaller model or a lower effort can score perfectly on an eval and still fail when a tougher request shows up later.

**Stage 1: trim output.**

- *Narration between tool calls.* Where nobody reads that text, test a system prompt instruction that forbids it. Verify accuracy separately for each model the agent will run on, because on long-horizon tasks commentary can help the model stay on track.
- *Schemas.* Structured outputs constrain the reply to a JSON schema sent in `output_config.format`. Treat that schema as fixed. The API converts a new schema into rules on the first request, which makes that request slower, and caches the rules for 24 hours after their last use. An edited or seldom-used schema pays the delay again.

**Stage 2: consider fast mode.** Fast mode is exempt from the ceiling concern, since it serves the same Opus 5.5 at higher speed. Adopt it if the task requires Opus-5.5-level intelligence and the time saved is worth double the standard price. An agent whose tasks are many short calls may not recoup that price, because fast mode mainly raises output tokens per second rather than shortening time to first token.

**Stage 3: adjust effort.** Effort controls how many tokens go to thinking, text and tool calls. Begin at the model's default and lower it until the eval shows accuracy slipping. Go above the default only if the improvement is worth the longer wait.